Blast Radius, a Claude Code mod that holds risky commands, was tested live in Claude Code before the fixes from its pre-release review. In those runs `rm -rf build` was held for more than 30 seconds, Cancel kept the files and Proceed deleted them. `git reset --hard` listed the two changed files, which Cancel kept, and `git clean -fdx` was held. Force pushes and migrations were not run, only checked against the command classifier. Its README says the fixes are covered by Node tests against a stand-in for Claude Code and haven't been re-run in a live session.